Workbench, in its legacy form at platform.claude.com/workbench, was a Claude Console tool whose sunset Anthropic announced on July 17, 2026. Access was set to end on August 17, 2026. The updated Workbench at platform.claude.com/playground did not support saved prompts, variables, or evals, so users were told that they could export whatever they wanted to keep, from the banner and under Organizational Settings.